Handing a laundromat chain's support bot over to its new owner, a freelance developer lists every account and admin site involved. The open question is whether anything on Anthropic's side belongs on the list.

It does only for one of the two Claude offerings on Google Cloud. Claude Models on Google Cloud (Anthropic managed) involves a new Anthropic organization for the project. Its management console is the Claude Console at `platform.claude.com`, which is opened from the Google Cloud console.

Claude Models on Google Cloud (Google managed) has no Anthropic organization, and the Google Cloud console is where it is managed.

If the bot's requests go to `claude.googleapis.com`, the handover covers the Anthropic organization and tells the owner to reach the Claude Console through the Google Cloud console. If they go to an Agent Platform host, the Google Cloud console entry is sufficient.